**Execution time limits of the code execution tool**

The Claude API code execution tool enforces a maximum execution time per tool call, and a call that runs past it returns an `execution_time_exceeded` error. Programmatic tool calling, added in `code_execution_20260120`, brings a further limit: every REPL cell, meaning each unit of code run in the Python interpreter session, is capped at 90 seconds of wall-clock time. Claude Haiku 4.5 doesn't offer programmatic tool calling.